**Three AWS-Related Names, One Status: Sorting Out Fine-Grained Tool Streaming**

Developers who work with Claude through Amazon's cloud meet three separate platform names: Amazon Bedrock, Amazon Bedrock (bedrock-runtime), and Claude Platform on AWS. For fine-grained tool streaming, the choice among them does not affect availability.

Fine-grained tool streaming is the Claude Platform feature that passes a tool's input to the client during generation. The API neither buffers nor validates that input first, which shortens the wait for the first fragment of a large parameter such as a document or a block of code.

| Platform | API | Status | Models |
| --- | --- | --- | --- |
| Amazon Bedrock | Messages API | Available | All |
| Amazon Bedrock (bedrock-runtime) | Messages API | Available | All |
| Claude Platform on AWS | Messages API | Available | All |
| Microsoft Foundry | Messages API | Available | All |

The last row is included for comparison, and it shows that Microsoft Foundry has the same status as the three rows above it.

Data handling is a separate matter with two statuses. Fine-grained tool streaming is eligible for HIPAA readiness, so an application with that requirement can use the feature on `/v1/messages`. It is eligible for zero data retention as well, but that status is qualified, since restrictions apply to Covered Models.

To turn the feature on, set `eager_input_streaming` to `true` on each user-defined tool that needs it and enable streaming on the request. The accumulated input might be partial or invalid JSON, so the client has to guard its parse.